**Late results carry the output of async work**

Late results, the further `tool_result` blocks for a call first answered with `status: "running"`, are where an async tool's output goes on the Claude Messages API. The first running result is the wrong place, because content that reads like a final outcome can lead a model such as `claude-opus-5-6` to treat the call as finished. With several calls running at once, repeat the job ID in each late result, which can help the model tell which call produced the output.